**Q: I have a big list to load into Tres, several hundred wallets. Does anything change at that size?**

One check is dropped. The tres-wallets-upload skill in the TRES Finance plugin for Claude Code normally includes an existing-wallet check, an API call that finds wallets already present in Tres Finance, and it lists that call among its mandatory steps. For a batch of more than 200 wallets, the skill tells Claude to skip the existing-wallet API check and to show an informational note. The threshold is written as "Batch > 200 wallets", so a batch of exactly 200 does not fall under this exception.